**Q: I was browsing Anthropic's financial-services repo on GitHub and saw a skill called earnings-analysis. What does it actually produce?**

It produces equity research earnings update reports. The `earnings-analysis` skill belongs to the earnings-reviewer agent plugin in `anthropics/financial-services`, and it directs Claude to write a professional report analyzing a company's quarterly results. The skill applies only to companies already under coverage, so it updates an existing view of a company and does not introduce a new name. It says the reports follow institutional standards, and it names the JPMorgan, Goldman Sachs and Morgan Stanley format. The repository's README adds that its agents draft analyst work product for review by a qualified professional and do not make investment recommendations.